Who controls access to Bypass permissions in the Code tab of the Claude desktop app depends on the plan. For Team and Enterprise, the decision comes from organization policy. For Pro, Max, and Ultra, the user enables it in Desktop settings by turning on **Allow bypass permissions mode**. This permission mode removes nearly all prompts before Claude acts, so Claude Code recommends it only for isolated containers and VMs.